Threshold compaction (beta) happens within an ordinary Claude Messages API request. The developer sets a token threshold on the request. When input tokens reach that threshold, the API summarizes the older context partway through handling the request, then continues producing the response from the compacted context. Summary and continued answer therefore belong to the same request.